**Regional endpoints (CRIS) for Claude on Amazon Bedrock**

A regional endpoint (CRIS) on Amazon Bedrock's `bedrock-runtime` endpoint routes Claude traffic through a specific geographic region. To use one, take the model ID, remove its `global.` prefix, and put a regional prefix such as `us.` in its place. The replacement has to be a prefix that this particular model takes, because the endpoint types on offer are listed model by model.

```text
Before: global.anthropic.claude-opus-4-6-v1
After:  us.anthropic.claude-opus-4-6-v1
```